**From several choices down to two**

Claude Opus 5 can be advised by Claude Fable 5.1, by another Claude Opus 5, or by other models. Neither of those named models may advise Claude Fable 5.2: the request comes back with a 400 error. Once Claude Fable 5.2 is the executor (the model doing the work and receiving advice), the list shrinks to Claude Fable 5.2 and Claude Mythos 5.2. These pairing rules belong to the advisor tool, which is in beta.